**Comparison: Readiness Levels and the AI-First Vision in Retail**

Anthropic's Enterprise AI Transformation Guide for Retail offers both a matrix for scoring a retailer's present state and a picture of what it could become. Two matrix dimensions can be set beside parts of that picture.

| | Merchandising and planning systems | Peak season resilience |
|---|---|---|
| Building foundation (1-2) | Spreadsheet-driven; tribal knowledge | Systems strain during holidays; manual scaling |
| Growing capability (3-4) | Centralized planning tools; historical analytics | Some cloud infrastructure; planned capacity |
| Transformation ready (5-6) | AI-augmented demand forecasting; automated replenishment | Auto-scaling; proven Black Friday/Cyber Monday performance |

On the merchandising side, the guide asks readers to picture category managers, six months out, making buying decisions informed by AI-powered demand forecasts that account for thousands of variables. It also says AI-first retailers can identify trends before competitors, which improves their odds of getting the right products to the right stores weeks earlier, and that they avoid the "out of stock" frustrations that drive customers to competitors.

For peak season, the six-month picture is customer service handling holiday volumes without adding temporary staff. A third scenario has marketing teams generating personalized content for hundreds of customer segments, with conversion rates improving from better-targeted messaging. The guide presents these as ways an organization "could look different."

Its other claims about AI-first retailers are that their shopping experiences feel like having a personal stylist even in mass-market contexts, that their service is more consistent across every channel, and that they decide from real-time data rather than last week's reports.